`Claude_ShowNotes` seemed an obvious label to the developer of a podcast hosting tool, who had bundled his episode-summary rules for reuse. That bundle is an Agent Skill, a package of instructions that Claude uses automatically when relevant, and the label belongs in the `name` field of the YAML frontmatter in its `SKILL.md` file. His choice breaks the rules for that field. Only lowercase letters, numbers, and hyphens are allowed, so the capitals and the underscore must go. Lowercasing it to `claude-show-notes` still falls short, because `claude` is a reserved word, as is `anthropic`. The value also cannot contain XML tags or exceed 64 characters. This version meets every rule:

```markdown
---
name: show-notes-v2
description: Drafts podcast show notes. Use when the user supplies an episode transcript.
---
```